**Five Go union constructors without `type_` (Claude Go SDK v2)**

These beta Managed Agents union constructors no longer take a `type_` argument in v2 of the Claude Go SDK, which uses API version `2026-10-21`:

- `BetaManagedAgentsEventParamsOfUserToolConfirmation`
- `BetaManagedAgentsEventParamsOfUserDefineOutcome`
- `BetaManagedAgentsDeploymentInitialEventParamsOfUserDefineOutcome`
- `BetaManagedAgentsMultiagentRosterEntryParamsOfBetaManagedAgentsAgents`
- `BetaManagedAgentsMultiagentRosterEntryParamsOfBetaManagedAgentsAdvisors`

The argument went away because required `Type` fields with a single possible value are now constants. In the latest SDK version, the last two names lose their final `s` and end in `Agent` and `Advisor`.